**Q: What are the stages of the LSEG plugin's `/analyze-swap-curve` workflow, start to finish?**

The command, part of the LSEG Financial Analytics Plugin, runs through six steps in order:

1. Gather input: the currency, plus an optional index and valuation date.
2. Discover swap templates with `ir_swap` in list mode.
3. Build the swap curve with `ir_swap` in price mode.
4. Overlay the government curve with `interest_rate_curve`.
5. Decompose real rates with `inflation_curve`.
6. Synthesize curve strategy views, including curve metrics and trade ideas.

Steps two through five call LSEG tools, and the final step turns their results into analysis.